**Halt text: exact wording and placement**

The halt text is what Claude Platform's computer use toolset (`computer_toolset_20260801`) uses for an action that your application skipped because an earlier action in the same turn failed. Put it in `content`, set `is_error` to `true`, and reference the skipped call's ID:

```json
{
  "type": "tool_result",
  "tool_use_id": "toolu_01Kf7k2WpB4zQx6sC9dR3hTf",
  "toolset_name": "computer",
  "content": "Not executed: an earlier computer action in this turn failed.",
  "is_error": true
}
```

The action that actually failed gets a different message, a short description of what went wrong.